An engineering manager at a language school has to pick a Windows UI framework for a video lesson app. She wants a quick reading of which option runs fastest and which is hardest to build.

The Zoom plugin's UI Integration Guide for Zoom Video SDK Windows gives its own ratings for three frameworks:

| Aspect | Win32 | WinForms | WPF |
|---|---|---|---|
| Performance | Best | Good | Good (extra conversion) |
| Complexity | Medium | Medium | Higher |

By the guide's ratings, Win32 and WinForms are equally complex, but Win32 performs best; it is the C++ option that calls the native SDK with no wrapper and lets the SDK render video. WPF is rated Good on performance, with an extra conversion noted, and Higher on complexity. It needs both a C++/CLI wrapper and BitmapSource conversion. These are qualitative labels from the guide, given without benchmark figures.